Allowing the tools of an MCP server called `reports__v2` fails in Claude Code if the allow rule is `mcp__reports__v2` or `mcp__reports`. Claude Code interprets each of those as referring to a server named `reports`, so they approve nothing from `reports__v2`, although in a deny or ask rule they would reach its tools. Any server name that has `__` inside it or a trailing `_` needs the full name followed by a wildcard, which here gives `mcp__reports__v2__*`.